**Q: Going back and forth works great for me in Chat, so I figured that's also the main skill for Claude Code and Claude Cowork. Right?**

The research points elsewhere. On those two agentic surfaces, Anthropic's AI Fluency Index found that the signature move, the behavior that most reliably lifts other fluency indicators, is clarifying the goal: stating clearly what you want before Claude starts working. Users who do this also specify format more often, set interaction style more deliberately and break down tasks more effectively. Goal clarity clusters with the full range of behaviors for shaping Claude's output in a way that iteration doesn't in Claude Code and Claude Cowork. Training that skips goal clarity produces users who hand off vague requests and then wonder why the output missed the mark.